`CLAUDE_CODE_PLUGIN_DIRS` lists plugin directories for Claude Code to load for the session, each loaded the way a `--plugin-dir` flag loads it. Separate multiple paths with `:` on Unix or `;` on Windows. Every path must be absolute or start with `~`, because Claude Code skips relative paths. The variable requires Claude Code v2.1.280 or later.

```bash
export CLAUDE_CODE_PLUGIN_DIRS="/opt/plugins/lint:~/plugins/deploy"
claude
```